Claude can send without asking first in one situation: a connector that is able to send has been given "Always allow" on its approval card. A connector is separate from the add-in's own mailbox access, and some of its actions need approval on each use regardless, including sending mail through the Microsoft 365 connector. On its own, Claude for Outlook leaves replies and invites as unsent drafts for a person to review. Unattended sending is not a recommended use of the add-in.